Regular backups with tested restores, monitored batch jobs with exception handling, monitoring of system availability and performance, procedures for managing and escalating incidents, and disaster recovery that is both planned and tested make up one set of controls over the IT environment. In audit-support, the SOX 404 compliance skill in the finance plugin of Anthropic's knowledge-work-plugins repository, this set is the IT operations category of IT general controls (ITGCs).